About 1.25x, full price, and a reduced rate that varies from model to model: these are the three costs an input token can carry under Claude API prompt caching. The 1.25x figure applies to tokens written to the cache, reported in `response.usage.cache_creation_input_tokens`. Full price applies to uncached tokens, found in `response.usage.input_tokens`. The reduced rate covers tokens served from the cache, and in the Python SDK the count of those hits is `response.usage.cache_read_input_tokens`.